**`maskClaims` in `sandbox.credentials.files`**

`maskClaims` is an optional field of a Claude Code `mask` entry. It is an array of strings containing at least one claim name, and it requires `decode`, the field that finds JSON Web Tokens (JWTs) when set to `"jwt"`. Claude Code masks only the named top-level payload claims inside each verified JWT and rebuilds the token around the modified payload, so sandboxed commands can read the other claims. When no named claim matches, `onExtractNoMatch` governs the outcome. On macOS, a masked file is unreadable inside the sandbox.